The lead developer at a small property-management startup is estimating a Claude assistant that will look up the date, compute a lease follow-up and set a reminder. Her draft estimate budgets fresh plumbing for every capability: passing messages, packaging results and deciding what happens next.

That plumbing is built once. The Claude Academy course on Claude with Google Cloud's Vertex AI builds basic tool-use infrastructure in Python, the code that lets Claude request functions and receive their results. Once it exists, it handles message passing, tool result formatting and conversation flow automatically, which makes it easy to build assistants that perform several related tasks in sequence. Per capability, her estimate needs three items: the tool's schema in the `tools` list in `run_conversation`, a case in the `run_tool` dispatcher, and the tool function itself.